**A benchmark setting that never took effect**

Someone comparing models with an OpenAI SDK might vary a field across runs against Claude, get a normal response every time, and assume the field was honored. That assumption is unsafe in the OpenAI SDK compatibility layer, where most unsupported fields that lack a documented 400 error are ignored without any error. One field known to be ignored in this way is `reasoning_effort`.